**Has any manga creator said how they feel about Orange using AI on their work?**

Manga artist Yajima did, in Anthropic's case study of Orange, the startup that localizes manga with Claude. Yajima said: "I'm comfortable with Orange's localization process. While AI plays a role, professionals polish the dialogue and capture the characters' nuances." The artist appreciated the care translators, typesetters and others take to stay true to a story's original intent and world-building, and said, "I'm genuinely happy with how the English versions turn out." Yajima also hoped Orange's process would carry their manga into as many languages as possible, beyond English, so readers worldwide could enjoy it.